**`file_policy` (TypeScript: `filePolicy`)**

`file_policy`, spelled `filePolicy` in the TypeScript SDK, is a constructor option of Claude's browser toolset class, which is in beta in the Python and TypeScript SDKs. It sets two things: upload roots and download path exposure. The option is specific to the browser. The computer toolset class doesn't take it, accepting only `configs`, `confirm` and `tool_configs` (TypeScript: `toolConfigs`).